**Why the first tool call that shows a form fails**

After Claude Desktop on 3P starts, the first tool call in which a local MCP server tries to question the user through a form ends in a failure, and Claude receives an instruction to repeat it. That is how the feature works in Claude Desktop 20.12914.0 or later, the versions that let a server put a form in front of the user during a tool call. The servers it covers are the local ones, which use `stdio`, that an administrator lists in `managedMcpServers`.